Programs is the Claude Console page to open when you need to know whether your organization has Enterprise Frontier Safeguards (EFS). Its address is https://platform.claude.com/settings/programs. An organization with access sees EFS listed there along with a **Configure** button. Access to this beta is one of the things to have before setting up customer-owned storage, the EFS feature that keeps a workspace's Sealed Safety Data in a bucket in your own cloud account.